A Skill, in the sense that Anthropic introduced on October 16, 2025, was an organized folder. It held instructions, scripts, and resources, and Claude loaded it dynamically in order to perform a specialized task. Skills came to the Claude Platform through the Agent Skills beta, identified as `skills-2025-10-02`. They had one stated dependency: the code execution tool had to be enabled for Skills to work.